Code Review, the Claude feature that Anthropic's changelog files under the Engineering department, now has three review levels: Quick, Standard and Deep. A review level determines how thorough Code Review is, and Owners are the ones who can choose it. Anthropic announced the change in a Claude changelog entry titled "Code Review now has three review levels", which lists Team and Enterprise as the account types it applies to.